To begin offering customers Enterprise Frontier Safeguards (EFS) on Google Cloud, a company first checks who manages its Claude deployment. EFS is the beta feature under which the company or the customer holds the bucket for safety data. One Google Cloud offering has a dedicated set of setup steps, and its Messages API support stops at three Fable models: Claude Fable 5, Claude Fable 5.1 and Claude Fable 5.2. That offering is Claude Models on Google Cloud (Google managed).